For weeks, an on-call engineer at a parking payments company has opened pods one by one to learn which belong to agents, what runtime each uses and where each is running. A single table would replace the routine.

Sandbox pods of self-hosted Claude Managed Agents are in the `cma` namespace and carry the label `anthropic.com/role=sandbox`, so `kubectl` can select them directly:

```bash
kubectl -n cma get pods -l anthropic.com/role=sandbox \
  -o custom-columns=NAME:.metadata.name,RUNTIME:.spec.runtimeClassName,NODE:.spec.nodeName
```

`NAME` is the pod's name, `RUNTIME` comes from `.spec.runtimeClassName`, and `NODE` comes from `.spec.nodeName`. On a cluster set up for `runc`, the standard container runtime used when nodes can run neither gVisor nor Kata, a session's pod shows `runc` under `RUNTIME` and a reserved sandbox node under `NODE`. Running a session first makes a sandbox start, which gives the command a pod to show.